**Q: When Claude Desktop sends telemetry under the Enterprise Admin Console, is it tied to our company, to individual users, or to neither?**

It depends on which kind you mean. Claude Desktop links both crash reports and product analytics to your organization, and it does so automatically, with no setup on your part. Product analytics get a second link: the app also attributes them to the Claude account of the user who is signed in.

Crash reports belong to the essential telemetry category, and product analytics are the non-essential category. Neither contains prompt or response content, and an administrator can turn each category off on the **Telemetry & updates** page of the console.